**Q: I want to type `/triage some complaint` in Claude Code and get back bug, feature, or question from a small model. What does the mod code look like?**

First register `triage` as a command with `$.command.register` in a `session.start` hook. Then handle it in a `command.run` hook whose matcher limits it to that command:

```javascript
on('command.run', { command: 'triage' }, async ($, e) => {
  const r = await $.model.complete({
    model: 'haiku',
    system: 'Reply with one word: bug, feature, or question.',
    prompt: e.args,
    maxTokens: 20,
    timeoutMs: 15000,
  })
  return { text: 'Label: ' + (r.isAnswered ? r.text.trim() : 'unknown') }
})
```

`e.args` holds the text typed after the command. A one-word reply needs few tokens, hence `maxTokens: 20`, and `timeoutMs: 15000` makes the call give up after 15 seconds. Running `/triage the export button does nothing` prints something like `Label: bug`. When the model doesn't answer, the label is `unknown`.